Kwame is debugging work that fails to reach his company's server, and he suspects the network settings of the environment his team created through the Claude API. His only record of those settings is an old chat message.

He can read them with the beta Get Environment endpoint, `GET /v1/environments/{environment_id}`. In its example response, a cloud environment's `config.networking` object looks like this:

```json
"networking": {
  "allow_mcp_servers": false,
  "allow_package_managers": true,
  "allowed_hosts": [
    "api.example.com"
  ],
  "type": "limited"
}
```

The `type` is `"limited"`, `allow_mcp_servers` is false, `allow_package_managers` is true, and `allowed_hosts` is an array with the single entry `"api.example.com"`. These are example values. Kwame retrieves his own environment and checks whether his server's hostname appears in `allowed_hosts`.